**`trace.set_tracer_provider(provider)` with the Anthropic Python SDK**

`trace.set_tracer_provider(provider)` registers a tracer provider, the OpenTelemetry object that creates spans and passes them to an exporter. The Anthropic Python SDK then uses that provider. For local printing, build it with `TracerProvider()` from `opentelemetry.sdk.trace`, and attach `SimpleSpanProcessor(ConsoleSpanExporter())`, taking both classes from `opentelemetry.sdk.trace.export`. Do this ahead of any call made through the client.

```python
from anthropic import Anthropic
from opentelemetry import trace
from opentelemetry.sdk.trace import TracerProvider
from opentelemetry.sdk.trace.export import ConsoleSpanExporter, SimpleSpanProcessor

provider = TracerProvider()
provider.add_span_processor(SimpleSpanProcessor(ConsoleSpanExporter()))
trace.set_tracer_provider(provider)

client = Anthropic()
```